To show where a company's revenue comes from, Anthropic's initiating-coverage skill splits it two ways using the `Revenue Model` tab of the financial model workbook. Product categories, 20-30 rows, usually begin near row 5, while geographic regions, 15-20 rows, usually begin near row 40. Both views carry columns for the product or region, historical years, projected years, % of Total and YoY Growth. Task 5 of the skill, in the anthropics/financial-services repository's equity-research plugin, names them Table 3 (Revenue by Product) and Table 4 (Revenue by Geography).